The noise-floor rule in the `/claude-api hillclimb` workflow decides whether iterating on a Claude-powered app against a fixed eval can demonstrate anything. The noise floor is the paired-difference confidence-interval half-width on the target metric. It has to be no larger than the headroom (ceiling minus baseline) and no larger than the smallest improvement the user would act on. Exceeding just one of them is enough to make a real in-scope win impossible to show, whatever the quality of the changes. More reps, more cases or a finer-grained metric address the problem, and they belong before the loop begins.